**Q: This is my first valuation, and I'd like to try the `creating-financial-models` skill from Anthropic's claude-cookbooks. What do I need to gather before asking for a discounted cash flow model?**

The skill lists seven required inputs for a discounted cash flow (DCF) analysis. Begin with historical financial statements covering 3-5 years. Next come four forward-looking items: revenue growth assumptions, operating margin projections, capital expenditure forecasts and working capital requirements. For the terminal value you need either a terminal growth rate or an exit multiple. Finally, supply the components of the discount rate, which `creating-financial-models` names as the risk-free rate, beta and the market premium.